Claude Sonnet 5.5 shares its reliable knowledge cutoff, June 2026, with Claude Fable 5.2 and Claude Haiku 5.5. Claude Sonnet 5.6 and Claude Opus 5.6 reach further, to October 2026. The term means the date through which a model's knowledge is most extensive and reliable. For Claude Sonnet 5.5, the training data cutoff falls in the same month, June 2026.